An operations engineer keeps a spreadsheet that logs every update to his company's custom skills for Claude, the packages of in-house workflows that Claude uses. He has been typing labels and dates by hand after each upload, and the entries are unreliable.

The values he wants come back from the upload call. In the Anthropic Python SDK, `client.skills.versions.create` returns an object with `version.id`, the ID of the new skill version, and `version.created_at`, which says when that version was created.

```python
from anthropic.lib import files_from_dir

version = client.skills.versions.create(
    skill_id=skill_id, files=files_from_dir(skill_path)
)
print(version.id)
print(version.created_at)
```

In this code, `client` is an `Anthropic` client, `skill_id` names the existing skill and `skill_path` points to its local directory. He can write both returned values straight into his log.